On a Monday morning a deputy general counsel scans the labels beside each filing in her company's tracker and has to decide which ones need a call this week. The tracker comes from the entity-compliance skill in Anthropic's claude-for-legal corporate-legal plugin, which gives every filing one of four status values:

- `current` means filed for the current period, with nothing due within 90 days.
- `due_soon` means due within 90 days.
- `overdue` means past the due date with no filed date recorded.
- `unknown` means there is no information and the item needs manual confirmation.

The definition of `overdue` depends on what the tracker holds: the due date has passed and no filed date is recorded. An `unknown` entry says nothing about timing either way, so her step there is to confirm with the registered agent or the Secretary of State.